The developer of a live customer-support widget wants a backup path for requests to Claude, and would like the server to handle the switch. He plans to add one parameter to his requests on Amazon Bedrock's `bedrock-runtime` endpoint and leave the application code alone.

What he has in mind is server-side fallback, configured with the `fallbacks` parameter. It is not supported on `bedrock-runtime`, the endpoint that serves the `InvokeModel` and `Converse` APIs. The replacement is the client-side fallback pattern, in which the fallback is handled on the application's side instead of the server's.

In practice, he leaves `fallbacks` out of every request sent to this endpoint and implements the client-side pattern in the widget's backend. Shared code that sets `fallbacks` for another platform needs a separate path for `bedrock-runtime`.